Pinned directories are a Linux feature of Anthropic Sandbox Runtime (srt): every existing ancestor of a protected path, up to the allowed write root covering it, is made a mountpoint. Protected paths here are write-denied paths, read-denied files or directories, and masked credential files. Inside the sandbox, `mv` or `rmdir` on a pinned directory fails with `EBUSY` ("Device or resource busy"), and `rm -rf` of a nested repository leaves the pinned directories and protected files in place. Pins lie buried under the mounts above them, so reads, writes, creation, renames and hard links inside or across a pinned directory work normally.